**`budget_reached` and the list cost reported with it**

`budget_reached` is the `stop_reason` of a Claude Managed Agents (beta) session that went idle at its spend cap. On such a session, `usage.list_cost` (the consumed cost at public list rates) equals `max_list_cost` or sits a fraction above it. The cap is checked between model requests, so the request that pushed the total over the line had already been admitted and completed before the pause. The small overage is expected behavior and not a billing error.